**Question:** Memory tool and context editing sound like the same thing under two names. Are they?

**Answer:** No, they address different problems, although Anthropic released both in beta on the same day, September 29, 2025. The memory tool worked across conversations: it let Claude store information and consult it later in another conversation. Context editing worked on the context of a conversation: it provided strategies for managing that context automatically. If a project assistant needs to recall a decision made last week, that is the memory tool's job. If a single long session is accumulating too much material, that is context editing's job. The memory tool stopped requiring a beta header on February 17, 2026.